**What signing out of Claude Code does to MCP logins**

Signing out of Claude Code 2.1.347 reaches your MCP servers too: where possible, they are asked to revoke the logins you used recently, and a warning lists by name any that could not be revoked. With some servers, this ends your sign-in on other computers as well. Both sign-out commands behave this way:

```
/logout
claude auth logout
```